Analysts at a verified security operations provider paste suspicious shell commands into a side panel and wait for Claude Mythos 5.2 to explain them. They want the answers sooner, and their manager wants to know the setup effort and the price.

Fast mode fits. Claude Mythos 5.2 supports it in Messages API requests through `speed: "fast"`, and the `fast-mode-2026-02-01` beta header isn't needed. On the Claude API, the price equals that of fast mode for Claude Fable 5.2: $16 USD per million input tokens and $80 USD per million output tokens. Standard speed on Claude Mythos 5.2 is $8 and $40, so the rates double.

A month with 10 million input tokens and 2 million output tokens would cost $320 in fast mode on the Claude API. For other platforms, the "Availability of fast mode" list shows where Claude Mythos 5.2 has it.